The first daily summary Claude sent to Marcus, a sales operations manager, was a wall of text with no links and the important people buried at the bottom. He has started rewriting it by hand in a notes app.

His morning brief in Claude Tag is a routine, meaning scheduled work that posts to his direct message (DM) with Claude, and he can sharpen it there. He replies in the first brief's thread with what would make it more useful. Feedback can cover format ("more scannable, always include links"), something to track over time ("each week, count how many questions in #sales-requests went unanswered for a day"), or what to prioritize ("messages from [names] first; skip routine posts in [channel]").

Then Marcus asks Claude to update the routine with that feedback, so the next brief fits how he likes to work.